**Q: We embed Anthropic Sandbox Runtime and want to supply our own `apply-seccomp`, possibly as part of a multicall binary. How is that configured?**

Use the Linux-only `seccomp` option of Anthropic Sandbox Runtime (`srt`), which has the keys `applyPath` and `argv0`.

`applyPath` points at the `apply-seccomp` binary to use instead of the packaged one. If nothing exists at that path, srt still uses the packaged binary.

Setting `argv0` makes srt invoke the binary as a multicall binary that dispatches on the `ARGV0` environment variable. That changes how the path is handled: `applyPath` is then used verbatim, with no existence check, and it must resolve inside the bubblewrap namespace.